Removing a service account from a workspace at the shell starts with an `org:admin` OAuth access token, from `ant auth login --scope org:admin` or a workload identity federation rule; an Admin API key is refused. That token goes in the `Authorization: Bearer` header, here through the variable `$ANTHROPIC_API_KEY`:

```bash
curl https://api.anthropic.com/v1/organizations/workspaces/$WORKSPACE_ID/service_accounts/$SERVICE_ACCOUNT_ID \
    -X DELETE \
    -H 'anthropic-version: 2026-10-21' \
    -H "Authorization: Bearer $ANTHROPIC_API_KEY"
```

The command invokes the Claude API's Delete Service Account Workspace Member endpoint, one of the beta organization endpoints.